**Merges that no longer wait for a click**

An engineering manager marked several GitHub tools as allowed months ago, and Claude Desktop still asked before it merged a pull request. He has come to count on that question and wants to keep it through the next update.

For third-party (3P) deployments, Claude Desktop v19.28495.1 (2026-12-15) changed the built-in GitHub connector. Claude no longer asks before these tools if `toolPolicy` names them as `allow`:

- `merge_pull_request`
- `push_files`
- `create_or_update_file`
- `delete_file`
- `actions_run_trigger`
- `pull_request_review_write`
- `delete_repository`

To keep the question, a tool must be set to `ask` before updating. He goes through `toolPolicy` and changes `merge_pull_request` and `delete_repository` from `allow` to `ask`.